# Incident Review: MCP Registry Login Fails After a Key Rotation

This illustrative review follows a team that publishes an MCP server to the official MCP Registry (in preview) with DNS authentication, the domain-based method that relies on a TXT record generated from a public/private key pair.

**What happened.** The team replaced its Ed25519 key with an ECDSA P-384 key, a codepath that also works on the LibreSSL binary that macOS ships by default. An engineer generated the pair and the record:

```bash
MY_DOMAIN="example.com"

openssl genpkey -algorithm EC -pkeyopt ec_paramgen_curve:secp384r1 -out key.pem

PUBLIC_KEY="$(openssl ec -in key.pem -text -noout -conv_form compressed | grep -A4 "pub:" | tail -n +2 | tr -d ' :\n' | xxd -r -p | base64)"
echo "${MY_DOMAIN}. IN TXT \"v=MCPv1; k=ecdsap384; p=${PUBLIC_KEY}\""
```

The `PUBLIC_KEY` value is the compressed public key in base64. Two DNS mistakes followed.

**Mistake 1: selector placement.** The engineer wanted to keep the new record apart from the old one and put it at `_mcp-auth.example.com`. The registry uses apex placement in the SPF style, not selectors in the DKIM style, so it never saw the record. A record under a selector makes authentication fail with a generic signature error.

**Mistake 2: a stale record.** After the new record moved to `example.com`, verification still failed. The old `k=ed25519` record remained at the apex, and a stale record is tried first.

**Resolution.** The team deleted the previous record, waited for propagation and logged in:

```bash
PRIVATE_KEY="$(openssl ec -in key.pem -noout -text | grep -A4 "priv:" | tail -n +2 | tr -d ' :\n')"
mcp-publisher login dns --algorithm ecdsap384 --domain "${MY_DOMAIN}" --private-key "${PRIVATE_KEY}"
```

Its rotation checklist now lists apex placement and removal of the previous TXT record as required steps.